"Where does the payload go, and what comes back?" asks a developer of a birdwatching journal app. She has to POST to a Claude API path that none of the Anthropic Python SDK's typed methods cover, and she already has a client object.

The client's `post` method handles undocumented endpoints:

```python
import httpx2
from anthropic import Anthropic

client = Anthropic()

response = client.post(
    "/foo",
    cast_to=httpx2.Response,
    body={"my_param": True},
)

print(response.json())
```

Three arguments make up the call. The path is the first one, and `"/foo"` is a placeholder for hers. Next, `cast_to` receives `httpx2.Response`, the response class of `httpx2`, which is the HTTP library that the SDK sends its requests with. That explains the `import httpx2` line. Finally, `body` holds the payload as a dictionary. Calling `response.json()` then reads the reply's JSON body.